**Code review: a polling script for Compliance API local sessions**

A teammate at a Claude Enterprise organization submitted this Bash request to find local sessions (Claude conversations on users' machines) active since the previous pass. The surrounding loop continues while the response's `has_more` is true, and it saves its cursor to resume a few days later.

```bash
curl --fail-with-body -sS -G \
  "https://api.anthropic.com/v1/compliance/apps/sessions/local" \
  -H "x-api-key: $ANTHROPIC_COMPLIANCE_ACCESS_KEY" \
  -H "anthropic-version: 2026-10-21" \
  --data-urlencode "created_at.gte=$LAST_PASS" \
  --data-urlencode "limit=1000"
```

**Wrong filter.** `created_at.gte` bounds by first activity, so a session that began earlier and continued after `$LAST_PASS` is excluded. Use `updated_at.gte`, which matches sessions whose last inference call (a Claude API call made by the client) is at or after the given time. It can sit alongside `created_at` filters, and it changes neither ordering nor pagination: results stay newest first by `created_at`.

**Limit too high.** The maximum is 500, and the default is 100.

**Wrong stop condition.** This response has no `has_more`. Send `next_page` back as `page`, moving forward only, until `next_page` is `null`.

**Stale cursor.** A walk should end within 24 hours of its start. The API accepts an older cursor but re-evaluates it against today's retention boundary, which can skip sessions whose oldest retained activity is close to aging out.

**Processing delay.** New sessions and messages typically take minutes to appear, so the script should not report a just-started session as uncaptured.

The corrected request for pages after the first follows; the first request omits `page`.

```bash
curl --fail-with-body -sS -G \
  "https://api.anthropic.com/v1/compliance/apps/sessions/local" \
  -H "x-api-key: $ANTHROPIC_COMPLIANCE_ACCESS_KEY" \
  -H "anthropic-version: 2026-10-21" \
  --data-urlencode "updated_at.gte=$LAST_PASS" \
  --data-urlencode "limit=500" \
  --data-urlencode "page=$NEXT_PAGE"
```